Three areas of an investment process were named when Anthropic and an investment firm described their expanded work on September 10, 2026. Research was the first, multi-step processes the second, and tool building the third. These are the places where T. Rowe Price, a global investment management firm, applies Claude, pairing Claude Cowork with research and multi-step work and Claude Code with tool building.